**I opened the Effort menu in Claude and see Low, Medium, High and Max among the choices. What's each one actually good for?**

These are effort levels, which control how much thinking Claude applies to a response on models that have the effort selector in the Claude app. Low and Medium work well for routine tasks, and they stretch your usage further. High offers the best overall balance of quality and speed. Max is the most thorough option, best for tasks that require the deepest possible reasoning and the most thorough analysis. Moving up the scale brings a trade-off: responses take longer and use more tokens, so you reach your usage limits faster. The level recommended for your model is marked "Default".